**Commit history of one config dictionary**

Three commits show how a Python coding assistant on `claude-opus-5-6` grew its tool result clearing setup. The strategy belongs to the Claude API's context editing beta, so each version is passed as `context_management` to `client.beta.messages.create(...)` with `betas=["context-management-2025-06-27"]`.

**Commit 1: "Turn on clearing of old tool results"**

```python
{"edits": [{"type": "clear_tool_uses_20250919"}]}
```

Nothing else is required. With the type alone, the API uses the defaults, including a trigger at 100,000 input tokens and 3 tool uses kept.

**Commit 2: "Clear earlier, and in worthwhile batches"**

```python
{"edits": [{
    "type": "clear_tool_uses_20250919",
    "trigger": {"type": "input_tokens", "value": 30000},
    "keep": {"type": "tool_uses", "value": 3},
    "clear_at_least": {"type": "input_tokens", "value": 5000},
}]}
```

Each new field pairs a `type` with a `value`. The commit message explains `clear_at_least`: whenever results are cleared, cached prompt prefixes are invalidated and a cache write is billed, after which later requests can reuse the new prefix. A minimum token count makes sure the removal is large enough to justify that.

**Commit 3: "Protect search results"**

```python
tools = [
    {"type": "text_editor_20250728", "name": "str_replace_based_edit_tool"},
    {"type": "web_search_20250305", "name": "web_search"},
]
edit = {
    "type": "clear_tool_uses_20250919",
    "trigger": {"type": "input_tokens", "value": 30000},
    "keep": {"type": "tool_uses", "value": 3},
    "clear_at_least": {"type": "input_tokens", "value": 5000},
    "exclude_tools": ["web_search"],
}
context_management = {"edits": [edit]}
```

Unlike its neighbors, `exclude_tools` is an ordinary list. Its entry matches the tool's `name`, `web_search`, and not the versioned `type`, `web_search_20250305`. Web search is now exempt, while output from `str_replace_based_edit_tool` can still be cleared.